Plugin/LSP install suggestions and the auto-mode default offer had their timing changed in Claude Code 2.1.251. Both now wait until the user has either sent or cleared what they are typing. The reason is that the Enter key press that sends a prompt should not be able to answer one of them.